**Worked example: a user says "m5-onboard go"**

A user working in Claude Code plugs an M5Stack board into a computer and types "m5-onboard go". That phrase is one trigger for the m5-onboard skill in the cwc-makers plugin, along with plugging in a board or wanting to flash, provision or reset an M5Stack or ESP32 device. The computer may run macOS, Linux or Windows.

**Choosing the variant.** The user named no model, so the skill directs Claude to keep the default of the `onboard.py` script, `--variant cardputer-adv`. Had the user named Core2, CoreS3, Basic or Fire, the matching `--variant` would be passed explicitly.

**Starting the run.** The skill has Claude launch the command with `run_in_background: true` and follow the log with the Monitor tool or periodic `tail` via Read:

```
python3 scripts/onboard.py --apps buddy 2>&1 | tee /tmp/m5-onboard.log
```

A foreground call is ruled out, because the Bash tool holds output until exit and the 2–3 minute run would resemble a hang.

**Reaching the flash stage.** The log prints `Enter download mode`. Native-USB boards have no software path into that mode, so Claude must stop and give the user these steps for the back of the device:

1. Press and hold G0.
2. While holding G0, briefly press and release RST.
3. Hold G0 about one more second, then release it.
4. Check that the screen is fully dark, which means download mode is active.

**Handling a miss.** Suppose the device reboots into UIFlow, its firmware, instead of going dark. G0 was released too early, and the user should try again with a longer hold. Claude is not to retry the script, move on or try a software workaround until the user confirms a dark screen. A later `Manual reset` prompt is relayed and waited on in the same manner.